**Q: I launch Claude Code with `--settings` and some sandbox options in it. Now `/sandbox` tells me "Sandbox settings can't be changed here", and `/status` shows `Command line arguments` under Setting sources. What do I need to undo?**

Your launch flag is the cause. The `/sandbox` command refuses to change Bash sandboxing settings while certain keys are set with `--settings`. When the **Setting sources** line of `/status` lists `Command line arguments`, remove these keys from what you pass to the `--settings` flag:

* `sandbox.enabled`
* `sandbox.autoAllowBashIfSandboxed`
* `sandbox.allowUnsandboxedCommands`

Then restart Claude Code. Remove every one of the three that you set, because a single remaining key still produces `Sandbox settings can't be changed here`. The same error also appears when managed settings set those keys, and in that case an admin needs to change them.